**Does the backup model pick up where the refused thinking left off?**

*I pictured fallback as a relay: Claude Opus 5.5 reasons partway, declines, and Claude Opus 5 continues from those notes. I'm also worried about paying for them twice.*

It isn't a relay. No permitted fallback model can read the thinking of the model that declined, so Claude Opus 5 would answer your request without Claude Opus 5.5's reasoning. The same is true for every pairing of a requested model and one of its permitted fallback models.

The billing worry goes away as well. When a model can't read a thinking block, the Claude API drops it from the request. You get no error for that block, and you aren't billed for it.